A code review bot's configuration file records how hard the model should think about each pull request, a value chosen after trials on Claude Opus 5.5. The maintainer is moving to Claude Opus 5.6 and wonders whether to copy the value across.

That value is the effort level. Claude Opus 5.6 and Claude Opus 5.5 have the same five effort levels, and both default to `medium`, so the copied value is accepted without an error. A given level doesn't mean the same amount of thinking on each model, though. The earlier trials describe Claude Opus 5.5 and don't settle which level suits Claude Opus 5.6.

The maintainer should start Claude Opus 5.6 at `medium`, then run a set of the project's own pull requests at several effort levels and compare the reviews before fixing a new value in the file.